# Walkthrough: finishing a bug fix in a Claude Code background session

Marco is attached to a Claude Code background session, meaning a session that keeps running when no terminal is attached. He has just fixed a bug and has a pull request open on GitLab.

He first wants release notes drafted without interrupting his work:

```
/subtask draft release notes for this fix
```

Claude Code spawns a forked subagent. Because this background subagent inherits the full conversation, Marco doesn't have to re-explain the bug, and the draft returns to his conversation when the subagent finishes. He skips `/fork`, which would copy the conversation into a separate background session. With agent view turned off, `/subtask` would be unavailable and `/fork` would spawn the forked subagent instead.

Next he runs the `/verify` skill. It builds the project's app, runs it and observes the result, which confirms the behavior directly rather than through tests or type checks.

Marco doesn't want the review that `/ship` runs first, so he starts `/steward` (alias `/ship:steward`), which skips it. The skill watches his open pull request in this session and pushes fixes for review feedback and failing checks. It supports GitHub, Bitbucket and Azure DevOps as well as GitLab, and its full syntax is `/steward [pr] [+bot]`.

At lunch he presses `←` to detach without stopping the session; `/exit` would do the same. When the pull request no longer needs watching, he sends `/steward stop`, then `/stop`. The background session stops, and its transcript and any worktree are kept. `/stop` also works on a background session when sent to it as a peek reply.